Telling a business owner only that an email went elsewhere leaves them with a dead end, so the line must also show where the item is now and which words bring it back up. For a bill, that looks like "→ ap-processor — bill staged there; say 'process my bills' to review", which names the receiving skill, the bill's location and the phrase to use. Lines of this kind make up the "Handed off" part of the digest that inbox-manager, a skill in Anthropic's Small Business plugin, tells Claude to write.